A freelancer joins a used-bookstore's project to test its Claude-based pricing assistant and receives a CSV with input and expected-price columns. The file looks tidy, and she is tempted to assume it is current and checked.

Before this file becomes the basis of an eval (inputs, a runner and grading for the Claude app), two facts have to come from the app's owner, asked directly instead of inferred:

- Are these inputs still representative of real traffic?
- Where did the expected outputs come from: written by a human, verified by a human, or produced by a model, and if so which model?

The second answer shapes the grading. If the expected prices came from a model being compared, scoring by match rewards imitating that model, and a rubric or pairwise judge, or human verification of a sample, is the better course.